**I figured the risky part of Claude prompt caching is getting it right the first time, and after that it's set and forget. True?**

The typical failure is a regression that comes after a good first implementation. Prompt caching is a prefix match on the exact bytes of the rendered prompt, so a later edit to prompt assembly can undo it. Common examples are a new dynamic field in the system prompt, a feature that rewrites conversation history, and a tool list that stops being deterministic.

A change like that misses the cache on every request and can go unnoticed for months, because Claude API requests still succeed and only the cost rises. Recheck the `usage` fields, including `cache_read_input_tokens`, whenever prompt-assembly code changes, and prefer a standing check such as an integration test or monitoring.